**A new result takes over the open area**

Chidi, who builds a property-search connector, notices something while testing in Claude. A second search swaps out the listing that is open beside the chat, but it leaves another vendor's mortgage calculator alone when that one is open there.

Claude opens a new MCP App view, one rendered instance of the app's UI, for each new tool call. If the new view supports `fullscreen`, it can replace a view that is already open:

- **Side panel**: the new view replaces the open one only if both came from the same connector.
- **Full screen**: the new view can replace the open one whichever connector it came from, provided the new view sends `ui/notifications/initialized` within 15 seconds of when Claude starts to load it.

The calculator came from a different connector and was in the side panel, so it stayed.